# Design Note: Asking, Stopping and Enforcing in Claude Code

Four changes from October 2026 deal with what Claude Code does, or leaves out, when a person might not otherwise notice.

### Browser actions in VS Code
In version 2.1.296 (October 9, 2026), Claude in Chrome in VS Code was changed to ask before browser actions in every session. That included sessions connected with `@browser`, and it brought VS Code in line with how the terminal behaves. Repeated prompts can be avoided: allowing a site for the session stops further asks.

### Work that starts during backgrounding
The `←` key moves a session to the background. Previously, a turn or a `!` command started during that move finished where the user could not see it. Version 2.1.296 made Claude Code stop such work instead.

### Plugins with the same name
When two enabled plugins share a name, one of them can have its hooks left out. Version 2.1.296 added a note in `/plugin` on the affected plugin, so the omission is displayed to the user.

### Organization rules and mods
A mod is an add-on that hooks into Claude Code. Where an organization manages the product, version 2.1.299 (October 14, 2026) improved enforcement against mods that users install themselves. The improvement covered managed permission rules, managed hooks and organization MCP tool names.

The first three changes require 2.1.296 or later, and the last requires 2.1.299 or later.